A new administrator at an insurance brokerage opens the company's Claude Enterprise settings and notices that the option keeping Claude's processing in the United States is switched on and will not switch off. He is an Owner, so permissions seem an unlikely cause.

The setting is US-only inference, found on usage-based Enterprise plans, which keeps inference (the model processing behind each response) on US servers. For some organizations it is fixed in the on position. This happens when the organization previously opted out of global routing, or when its contract contains US-only inference requirements. In either case the setting is already on and cannot be changed. The organization's existing pricing terms continue to apply. The administrator's next step is to contact the company's account team, which handles questions about this arrangement.